Back from two weeks of leave, a frontend developer named Sofia opens Claude Code and sees `Google Cloud credentials expired or invalid`. The message tells her to refresh her Google Cloud credentials. Before her holiday everything worked with Claude Models on Google Cloud (Anthropic managed), the Anthropic-run Claude API reached through her company's Google Cloud project.

When the message asks for a refresh, the fix is to create Application Default Credentials again, meaning the Google Cloud credentials that Claude Code uses. With a Google account, Sofia runs:

```bash
gcloud auth application-default login
```

She signs in with the account that holds `roles/claude.user`, and she unsets `GOOGLE_APPLICATION_CREDENTIALS` if it is set, because Claude Code ignores the saved credentials while that variable names a file. Anyone who authenticates with a service account key file uses a new key and points `GOOGLE_APPLICATION_CREDENTIALS` at its path.